**Does an active connection need unlinking before a new approval?**

For a customer who is still linked through Claude Platform OAuth (beta) Linked billing, the answer turns on whether the connection has a refresh token. If it does, unlink first and then have the customer approve again. Having lost your copy of the token changes nothing, because the connection still counts as having one. To know which case applies, look at what the customer approved: a refresh token exists if the approval included `offline_access`.